**Q: Isn't the strategic priorities part of the S&P Global Sales/BD tear sheet just the earnings bullets from the equity research version, reused?**

No. The Sales/BD reference in the S&P Global plugin's tear-sheet skill says Strategic Priorities & Management Commentary is not an earnings recap and forbids reusing the equity research tear sheet's bullets. It calls for 3-5 strategic themes, each with a thematic label and supporting data points, as in this sample: "**International Growth:** Opening new offices in EMEA; Europe now represents 25% of revenue, up from 18%." Each bullet should answer what the company cares about right now and what evidence supports it. The reasoning is that a rep who knows what the CEO is talking about can align the pitch.